The response body of the Compliance API's remote session messages endpoint (Claude Enterprise only) is a JSON object with three top-level keys. `session` is an envelope of metadata about the cloud session, `data` is the paginated array of messages, and `next_page` is `null` once the last page is reached. One element of `data` has this shape, with the text shortened:

```json
{
  "id": "csev_01HjKmNpQrStUvWxYzAbCdE2",
  "role": "user",
  "created_at": "2026-07-01T17:04:05Z",
  "content": [
    {"type": "text", "text": "...", "truncated": false}
  ],
  "sent_by_user_id": null,
  "content_unavailable": false
}
```